**Why entry position does not decide execution in a FHIR transaction**

References between entries of a FHIR transaction Bundle work correctly because the entries run in a set sequence based on their method, whatever their position in the list. DELETE entries go first and POST entries second, followed by PUT/PATCH, with GET last. A GET written above a POST is therefore still handled after it. Anthropic's `fhir-developer` skill, part of the Claude for Healthcare plugin, documents this rule in `references/bundles.md` under the heading "Processing Order".